**Same-day visibility into Claude usage, platform by platform**

How recent a number can be depends on which report produces it. Claude Platform's Usage and Cost Analytics API (beta) receives data typically within 4 hours and sometimes as late as 24. The fresher option for tokens is a legacy Admin API report, `GET /v1/organizations/usage_report/messages`, which runs about 30 minutes behind. It shows the current day when `bucket_width` is `1h` or `1m`, publishing each bucket after that bucket ends; at `1d` it goes no further than the last UTC midnight.

Cost has no equally fast path. The legacy `GET /v1/organizations/cost_report` works in whole days, stops at the last UTC midnight and excludes Priority Tier costs, which sets it apart from `usage_report/messages`. Dollars for today are available only from `GET /v1/organizations/analytics/cost`, up to the `data_refreshed_at` timestamp that marks where complete data ends.

A Claude Console organization has all of these reports. Claude Models on Google Cloud (Anthropic managed) has the legacy usage report but no legacy cost report. Its analytics calls go through the organization-level base URL, where `usageAnalytics.list` permits `/usage` and `costAnalytics.list` permits `/cost`.

Claude Platform on AWS offers neither legacy report, which leaves the analytics endpoints and their longer delay. The IAM actions `ListAccountUsage` and `ListAccountCost` authorize those calls, and a response includes only workspaces in the region of the endpoint that was called.

Claude Enterprise has four legacy reports of its own under `/v1/organizations/analytics/`: `usage_report`, `cost_report`, `user_usage_report` and `user_cost_report`. Despite the similar names, they are not faster. They carry the same 4-to-24-hour delay as the new endpoints, along with the 2026-01-01 earliest date and the 456-day lookback, so they serve neither same-day nor pre-2026 questions.